**I've built my own history trimmers before. Does `compaction_control` just drop the oldest messages?**

No, it summarizes and then clears everything. According to the Claude Cookbook's November 24, 2025 recipe on automatic context compaction, the `compaction_control` parameter in the Anthropic Python SDK works in five steps:

1. It monitors token usage on each turn of the conversation.
2. When usage exceeds the threshold, it injects a summary prompt as a user turn.
3. The model generates a summary, wrapped in `<summary></summary>` tags.
4. The conversation history is cleared, and the conversation resumes with only the summary.
5. The task continues with that compressed context.

After a compaction, the summary is all the agent has of the earlier turns. Recent messages are cleared along with the old ones.